**I want to compare a handful of cities at once in Claude. My understanding is that the Tomorrow.io Weather MCP App tops out at six places. Correct?**

Yes, six is the stated limit for both the weather comparison and the air quality comparison. The Multi-Location Weather widget in the Tomorrow.io Weather MCP App compares current conditions side by side across up to 6 cities. The Multi-Location Air Quality widget compares AQI, the Air Quality Index, across up to 6 locations. The first of these is described as comparing current conditions; the 6-day outlook is a feature of the app's separate Weather Forecast widget. A prompt from the app's Claude marketplace listing, "Compare air quality in LA and Beijing", shows the kind of two-place request involved.